At a catering company, a menu-costing script makes one plain call to the Claude API with no betas and these values:

```json
{"max_tokens": 4096, "thinking": {"type": "enabled", "budget_tokens": 4096}}
```

It fails with a 400 `invalid_request_error` whose message begins "`max_tokens` must be greater than `thinking.budget_tokens`." The developer is puzzled, having heard that some agents run with a reasoning allowance above their output limit.

Both things can be true. The script uses extended thinking, the deprecated setting with a fixed budget, and the rule about `max_tokens` applies only when interleaving (thinking between tool calls, enabled by the `interleaved-thinking-2025-05-14` beta on models where it works) isn't in effect. The script has no interleaving, so a budget equal to or larger than `max_tokens` is rejected. Raising `max_tokens` above 4,096 or lowering the budget below it fixes the call.